# Support thread: a document-heavy session will not create

*Product: Claude Managed Agents (beta, header `managed-agents-2026-04-01`).*

**Marek:** We seed sessions through `initial_events`, the array of events sent with the create request. Three `user.message` events each carry 40 file-sourced `document` content blocks. The call returns 400, although no single event is near 100.

**Support:** That limit covers the whole list. Three events of 40 make 120 file-sourced `document` blocks, and anything above 100 in total is rejected with 400. Request size is a separate check with a different status: a body over 32 MB returns 413.

**Marek:** Did the first two messages get stored? Should I clean up a half-built session?

**Support:** There is nothing to clean up. Validation is all-or-nothing, so a failure rejects the entire request and no session is created.

**Marek:** I cut it to 90 blocks and added our two `user.define_outcome` events, which give the session its outcome. It is 400 again.

**Support:** A create request takes at most one `user.define_outcome` event, and that event must include a `rubric`. More than one returns 400, and so does one that lacks the `rubric`. Otherwise it is accepted under the same conditions as sending it to an existing session.

**Marek:** Are content rules looser at creation?

**Support:** They are identical. Seeding works exactly as if you posted each event to the send events endpoint right after creating the session. Each event is validated and persisted in list order, with a server-assigned ID, before the create response comes back.

**Marek:** One outcome with a rubric and 90 blocks went through.